**Deny Spend Limit Increase Request (Claude API)**

Deny Spend Limit Increase Request is the Claude API endpoint that rejects a spend limit increase request that is still pending. It uses the POST method, and the request to reject is identified in the URL itself:

```
POST /v1/organizations/spend_limit_increase_requests/{spend_limit_increase_request_id}/deny
```

The path has one parameter, `spend_limit_increase_request_id`, a string that holds the ID of the spend limit increase request. Denying a request that has already been approved returns HTTP 400.